**`nesting deeper than 28000 levels is not supported`**

Seeing `nesting deeper than 28000 levels is not supported` on Claude Code v2.1.299 or later means a mod handed over a value with too much depth. It ends the rejection message when the value was an argument to a mods API call or a changed event given to `next`. It appears in the reporting notice when a hook's return value was refused. Async generator hooks (one on `turn.step`, for example) and `ui.render` are outside the `next` and return value checks, and `ui.resolve` is outside the return value check too.